**Decision guide: which tool changes are safe mid-conversation with preserved thinking?**

Claude models that run the preserved-thinking prefix check, such as Claude Fable 5.1 on the Claude API, verify that the conversation before a replayed `thinking` block has not changed. The tool definitions are part of that comparison. Use the table before altering tools between two requests of one conversation.

| Change | Effect on earlier thinking | Reported as |
|---|---|---|
| Reword one tool's description | Invalidated | `prefix_binding_mismatch`, `pattern=tool_schema_changed` |
| Edit a tool's `input_schema` | Invalidated | `prefix_binding_mismatch`, `pattern=tool_schema_changed` |
| Add a plain tool | Invalidated | `tool_set_changed` |
| Remove a plain tool | Invalidated | `tool_set_changed` |
| Send the same tools in another order | Still valid | No break |

The first two rows share a label, so `tool_schema_changed` alone does not tell you whether the wording or the schema moved. "Invalidated" covers every thinking block produced before the change.

Deferred tools are a special case. A tool marked `defer_loading: true` sits outside the comparison until something references it.

**If the set of available tools must vary,** keep each tool's text frozen for as long as the conversation lasts, and add or withdraw tools by reference.

**If a new definition has to arrive partway through,** the `inline-tools-2026-09-15` beta offers an append-only route: append a `tool_addition` that carries the definition. This option depends on that beta.

**If your code merely emits tools in a varying order,** no fix is needed for this check.